# Questions and answers: the authorization step of Sign in with Claude

These answers apply to Sign in with Claude during its beta, when behavior can still change.

**Where does the user go after clicking the button?**
To `https://auth.claude.com/oauth/authorize`. The app's back end replies to the click with a 302 redirect to that authorization endpoint, and the user signs in to Claude and approves the app there.

**What will the user be asked to approve?**
That depends on the `scope` parameter. With `openid email`, the page lists **Confirm your identity** and **Share your email address**.

**How does the app get the user's name?**
It adds `profile` to the scopes.

**Does the user have to pick an organization?**
For these scopes, the approval page doesn't ask for one.

**What does the back end remember while the user is away?**
It keeps three random values, made new for this sign-in and stored with the browser session. `state` is checked when the browser returns to the redirect URI. The code verifier, part of Proof Key for Code Exchange (PKCE), is sent with the code to get the ID token. `nonce` is checked while validating that token.

**Can the URL's parameters be kept out of the browser?**
Yes. A pushed authorization request does this, and it adds a request from the back end.

**What if the app needs another ID token later on?**
It should ask for a refresh token as part of the authorization step.

**Is a plain link fine for a logged-in user who wants to add Claude as a login?**
No. When the user is already logged in to the product, the flow should start from a form.